**Fixed what the failed checks listed and reapplied Terraform. Can I hit activate again right away, with the same `estrg_` ID?**

Hold off for 10 minutes, because you applied the Terraform file again. After that, resend the Admin API activate request. This is the normal recovery from `storage_verification_failed` on a Google Cloud Storage bucket used for customer-owned storage in Enterprise Frontier Safeguards (beta).

The ID identifies the External Storage, Anthropic's record of your bucket, and you usually keep it. The exception is a `message` in `error.details.failed_checks` that tells you to create new External Storage. In that case, activate the new record rather than retrying the old one.